Section 8.2 (Safety and Other Assessments) of the clinical trial protocol template in the anthropics/healthcare clinical-trial-protocol skill includes instructions about screening. Writers discuss the sequence of events during screening and any decision points on participant eligibility. They state the time frame before enrollment within which screening procedures must be performed; the template's example is "within 28 days prior to enrollment." If a separate screening protocol is developed, they describe how it will identify participants. They also discuss any special conditions that must be achieved during enrollment and/or initial administration of the study intervention.